`POST /v1/organizations/tunnels/{tunnel_id}/archive`, the beta Archive Tunnel endpoint of the Claude Admin API, is deprecated. It still archives MCP tunnels for existing integrations for now, but `/v1/tunnels` on the Claude API supersedes it, and the Admin API endpoint will be removed after a migration window. Code that depends on this path therefore has a limited life and needs to move to `/v1/tunnels` before the window ends.